# Worked example: one bug fix in a channel after the switch to Claude Tag

A team has moved its Slack workspace from the earlier Claude in Slack to Claude Tag, the version of the `@Claude` app that uses one shared identity in channels. Their admin has configured GitHub access for the channel, which is needed because repositories from individual users' linked accounts don't carry over.

**Monday morning.** Priya, who never linked a claude.ai account, mentions `@Claude` in `#web-team` and asks it to fix a broken date format. Claude takes the request. By default, Claude Tag accepts channel work from users with no linked account. If the admin narrows the access restriction setting to organization members, that openness ends.

**An hour later.** Marco reads the thread and replies that the fix should cover the export screen as well. He didn't start the task, but his reply steers it, since anyone can do so by answering in the thread.

**The code.** Looking at who wrote the change, Marco finds that the author is the Claude GitHub App. Claude Tag doesn't author channel code work as the person who asked for it.

**Tuesday.** Priya is away. Lena opens the thread, reads the result and continues from there. It stayed in the channel where the whole team could see it.

Nobody in this sequence held the task personally. In Claude Tag channels the work is the channel's, whoever made the first request. Had Lena written to `@Claude` in a one-to-one direct message instead, that conversation would run on her own claude.ai account, as before the switch.